Tomás wrote a proposal for the Model Context Protocol (MCP) specification, known as a SEP, and it will not be finished before the deadline. He is drafting a message asking the Core Maintainers to hold the release for a few weeks, because he fears that missing the cutoff kills his work.

Under MCP SEP-3398 (Release Cycle Updates, accepted 2026-10-14), the release will not be held, and his proposal is not lost either. Unfinished proposals move to a later cycle while the release date stays fixed. The reasoning is that delaying one release for unfinished work would make the next release harder to plan.

A missed deadline counts as a deferral, not a rejection. Tomás can keep developing the SEP, since proposal development continues year-round, and aim for a later release. Releases come every six months, generally in late March and September.